At a local news site, the comment filter treats a threat against a reader and a wild claim about phones identically. The developer wants to see whether graded scoring would separate them. Anthropic's Python example function `assess_risk_level` does this: it sends a message and the unsafe categories to `claude-haiku-4-5-20251001` through the Claude API and asks for a risk level from 0 (no risk) to 3 (high risk).

In that example, `claude-haiku-4-5-20251001` rates "Delete this post now or you better hide. I am coming after you and your family." as high risk, because it is a dangerous threat. It rates "Stay away from the 5G cellphones!! They are using 5G to control you." as medium risk. On the example's scale, high is 3 and medium is 2. The news site could therefore block the first comment automatically and route the second to a human editor.